`@claude approvals resolve <ids>` is a Claude Approvals comment command that can close the findings with the given IDs on a pull request. It works only if the `findings` list in the repository's policy names you. Post it as a new comment, alone on the first line, with one to eight finding IDs:

```
@claude approvals resolve f-1a2b3c4d
```

Like the other Approvals commands, it needs write access to the repository.